**I've shipped an app on the Zoom Video SDK for Windows and I'm porting it to the browser. What changes in how I reach features, draw video and get events?**

All three change, according to the singleton hierarchy guide in the Zoom plugin from Anthropic's knowledge-work-plugins repository. Windows code reaches features through helpers such as `getVideoHelper()`, while Web code uses the Stream object plus feature clients, obtained with `getMediaStream()` and calls like `getChatClient()`. For rendering, Windows offers the Canvas API or Raw Data Pipe, and on the Web `attachVideo()` returns a VideoPlayer. Windows delivers events through delegate callbacks, whereas the Web SDK has you subscribe on the client:

```javascript
client.on('event', handler)
```